**Catching correctness bugs before shipping with Claude Code**

To have your current diff examined for correctness bugs in Claude Code, run `/code-review` or its alias `/review`. If the findings should be applied as well as reported, include `--fix`. When the target is a pull request rather than your current diff, supply its number:

```
/code-review high 1234
```

For a review carried out by multiple agents in the cloud, the form to use is `/code-review ultra`.